**Yank, paste, indent, join, undo and repeat in Claude Code's vim mode**

In NORMAL mode of Claude Code's vim editor mode (enabled in `/config` → Editor mode), `yy` and `Y` both yank, meaning copy, the line. `yw`, `ye` and `yb` yank a word, to the end of a word, and back. `p` pastes after the cursor and `P` pastes before it. `>>` indents the line and `<<` dedents it. `J` joins lines, `u` undoes, and `.` repeats the last change.